**Issuer has a realm path, so where does the document live?**

*Experienced with OAuth, new to Claude Enterprise MCP tunnels. For split metadata, our new issuer ends in `/realms/example`. Do I still edit the root well-known document?*

Edit the path-specific one. When the new `issuer` includes a path like `/realms/example`, the document to change is `/.well-known/oauth-authorization-server/realms/example`, with the issuer's path appended after the well-known segment.

For an issuer with no path, the authorization server's document to edit is `/.well-known/oauth-authorization-server`. Some servers publish only `/.well-known/openid-configuration`, and in that case you make the edits there. Split metadata, the method in which the published documents list one hostname for browsers and a tunnel hostname for Claude, also requires an edit to the MCP server's `/.well-known/oauth-protected-resource`.